"I changed the title of my plugin and the old one won't go away," says Mei, a technical writer who built a Claude Code plugin of style-checking skills. She edited `displayName` in `.claude-plugin/plugin.json`, the plugin's manifest, to read "Docs Style Kit". Her team's marketplace entry, the record that lists the plugin in their marketplace, still sets this:

```json
"displayName": "Writing Helpers"
```

The entry is the cause. Claude Code gives a marketplace entry's display fields, `displayName` among them, priority over the same fields in `plugin.json`. Mei needs the marketplace owner to update `displayName` in the entry to "Docs Style Kit".

Changing the entry's `strict` field wouldn't help her. That field controls whether the entry may add components to a plugin that has a manifest, while display fields follow their fixed precedence under either `strict` value.